A yoga studio's Claude agent has two tools: one computes class-pack prices from a fixed table and the other emails members. Nervous about the emails, the developer proposes faking both tools for the test run.

The preferred way to evaluate a Claude app is to run its real entry point and measure real outcomes. Stubbing, which replaces a tool with a stand-in, is reserved for runs that would be unsafe or irreproducible. That covers tools with real-world side effects, such as sending emails, writing to databases or deleting files, and tools that depend on live external state that has since changed. The email tool meets the first condition and gets a stub, so the eval grades the model's tool calls and response text for it. The price tool has no side effects and reads unchanging data, so it runs for real.